**`enforced_spend_limit_reached` blocks customer-billed traffic too**

`enforced_spend_limit_reached` is what to check once your organization has hit the monthly spend cap of its usage tier. From that point the Claude API refuses all of your organization's requests. That includes those charged to customers through Linked billing, the beta Claude Platform OAuth feature where a linked customer's Claude organization pays. The effect is one-sided: usage billed to a customer never adds to your total against the cap, yet it is refused along with everything else when the cap is reached.